**Q: Which ICH GCP sections does the clinical-trial-protocol skill's template cite for its protocol deviation practices?**

The example text on protocol deviations in `FDA-Clinical-Protocol-Template.md`, an asset of the clinical-trial-protocol skill in Anthropic's anthropics/healthcare repository, says its practices are consistent with three parts of International Conference on Harmonisation Good Clinical Practice (ICH GCP):

- 4.5 Compliance with Protocol, sections 4.5.1, 4.5.2 and 4.5.3
- 5.1 Quality Assurance and Quality Control, section 5.1.1
- 5.20 Noncompliance, sections 5.20.1 and 5.20.2

These references follow the template's definition of a deviation and its statement that the site develops and promptly implements corrective actions. They belong to customizable example text.